A front-end developer at an insurance broker is building a "my team's Claude courses" widget and needs realistic mock data before the backend exists.

The Admin API's Claude Academy enrollments list returns a `data` array and `next_page`. Each item is one member's record in one course:

```json
{
  "data": [
    {
      "type": "academy_enrollment",
      "id": "acen_01HXYZABCDEFGH",
      "actor": {
        "type": "user_actor",
        "user_id": "user_01J3K4L5M6N7P8",
        "email_address": "sam@example.com"
      },
      "course_id": "acco_tk9do23ky8ac",
      "course_title": "Claude Code 101",
      "status": {
        "type": "completed",
        "completed_at": "2026-10-08T18:04:00Z"
      },
      "created_at": "2026-10-03T16:20:00Z",
      "updated_at": "2026-10-08T18:04:10.250000Z",
      "badge_issued_at": "2026-10-08T18:04:10Z"
    }
  ],
  "next_page": null
}
```

This example is a completed enrollment, with `completed_at` inside `status`. The `user_id` and `email_address` fields belong to a `user_actor`, and Anthropic can add other actor types. The widget also needs an empty state: an empty `data` array means no enrollments count toward the organization. The endpoint serves Claude Enterprise organizations without HIPAA readiness enabled.